Two finalists are a few points apart, and the owner of a service business wonders whether the top score is really the person his crew lacks. The gotchas file of the hiring-screener skill, part of Anthropic's small-business plugin, shows how Claude should report a ranking in that spot. Its "good" example, written with sample candidates, reads:

```
"Ranked by the rubric: Marcus 89, Dana 84, Priya 81. Evidence on each below.
Dana scores lower on rooftop specifically but higher on customer contact,
which you weighted at 20 — worth a look if that's the bigger gap on the crew."
```

The rubric is the weighted list of criteria that candidates are scored against. The example states the scores, then points out a trade-off: second-ranked Dana does better on a criterion that the owner weighted. Whether customer contact is the bigger gap on the crew is left for the owner to judge.